How to request an edit to an artifact that Claude built depends on how much of the page should change. For the entire artifact, the person asks in the conversation, for example to regroup priorities by owner when they are currently grouped by day. For a single part, the person points at the exact spot and writes the request there, leaving the Send to Claude option checked. That spot-level route begins by clicking Comment.